**What to include in a request about personal data in a Claude response**

A request to Anthropic about personal data appearing in a Claude response should contain as much relevant detail as the requester can give, because the detail helps Anthropic assess it. Information to include covers items such as:

- the requester's name
- the requester's email address
- screenshots or details of the response that shows the personal data
- the prompt used
- the URLs referenced

This advice belongs to Anthropic's guidance for consumer products such as Claude Free, Pro and Max.